**Recognizing a `svac_` identifier**

An identifier such as `svac_01SDCCSbTxrXDpWc1phhtcfK` has the form of a service account ID in the Claude API, where `svac_` is the prefix those IDs start with. To read the record of the non-human identity behind the ID, a caller puts the whole string, prefix included, at the end of `/v1/organizations/service_accounts/` in a GET request. The beta Get Service Account endpoint names that position in the path `service_account_id` and types it as a string.